**Where `adaptive` does not belong**

`adaptive` is the name of a thinking mode in the Claude API, the one in which Claude determines when to think and how much. It is not among the effort levels, which are `low`, `medium`, `high`, `xhigh` and `max`, so it should never be passed as the value of `effort`. Python SDK arguments, wrong and right:

```python
output_config={"effort": "adaptive"}   # wrong: a thinking mode
output_config={"effort": "medium"}     # right: an effort level
```